The output limit of a Claude API request is spelled `max_tokens`, with `maxTokens` in the Java and PHP SDKs and `MaxTokens` in the C# and Go SDKs. When structured JSON is cut off, the response reports `stop_reason: "max_tokens"`. Retry with a higher value that leaves room for about twice the expected output, thinking included. In this Python retry, `messages` and `output_config` hold the values from the first attempt, which used 1024:

```python
if response.stop_reason == "max_tokens":
    response = client.messages.create(
        model="claude-opus-5-6",
        max_tokens=2048,
        messages=messages,
        output_config=output_config,
    )
```